Picture a research assistant that must show readers the sentence in a report that backs each of Claude's statements. That requirement decides which API to build on. Claude returns supporting passages through a feature called citations, which the Messages API offers and Claude Managed Agents does not support. In the Python SDK, the request is a `client.messages.create` call whose document block turns the feature on:

```python
{
    "type": "document",
    "source": {
        "type": "text",
        "media_type": "text/plain",
        "data": "The grass is green. The sky is blue.",
    },
    "citations": {"enabled": True},
}
```